**Q: We want to upgrade live conversations from Claude Opus 5 to Claude Fable 5.2, with a rollback switch. Will either move throw errors or cost us reasoning?**

The upgrade is lossless: Claude Fable 5.2 can read the thinking blocks that Claude Opus 5 produced, so a conversation moved from `claude-opus-5` to `claude-fable-5-2` keeps its earlier reasoning.

Rollback is where something goes missing. Claude Opus 5 can't read Claude Fable 5.2's thinking blocks, so the turns after the switch run without that reasoning. You won't see an error for it. The API drops the unreadable blocks before the model receives them, the request succeeds, and you aren't billed for the dropped blocks.